# Worked example: connecting a service to Claude Tag without handling its secret

Priya holds the **Claude Tag Admin** permission, which, like the **Owner** role, lets her add connectors. A connector gives Claude its own credential for a tool so it can act in that tool from Slack channels. She wants to connect a service that uses a Bearer token, but Marco on the platform team holds the token.

**Sending the link.** Priya opens the service's connect form and clicks **Copy setup link for another admin**, then sends the link to Marco. Despite the button's wording, Marco needs no admin role. He opens the link, signs in to their Claude organization, and submits the token there.

The button is available because the credential type is Bearer. Setup links support only Bearer and Basic credentials, and they can't carry path prefixes. Had Priya added a path prefix in the form, the button would have been unavailable.

**While she waits.** No connector covers this service yet, so the unused link is listed on the **Claude's connectors** tab under **Setup links waiting for a teammate**. If the service already had a connector page, the link would be a row in that page's **Access from** table reading **Setup link waiting for a teammate**, changing to **Setup link expired** after it lapses.

**Approving.** Marco's submission doesn't activate the credential. Priya goes to the **Requests** tab in claude.ai admin settings, under **Notifications** or the bell at the top. (In Enterprise organizations that have **Home**, the tab is under **Home**.) She clicks **Review** on the **Approval needed** row and then **Approve**; the other choice is **Reject**.

**Narrowing.** Priya wanted the token limited to specific paths. Since the link couldn't carry them, she restricts the credential by path now that it is approved.